**Per-request facts for scheduling, caching, and attribution**

A router deciding how to schedule a Claude Code request, whether to cache for it, or whom to attribute it to can rely on per-request facts that Claude Code supplies in headers. Prompt text and file contents are left out of these values, which consist solely of printable ASCII. Sending them takes Claude Code v2.1.273 or newer, plus `CLAUDE_CODE_GATEWAY_HINT_HEADERS=1` on any connection other than a direct one to the Anthropic API. Collectively they are called gateway hint headers.